**Practice set: promptable or non-promptable on Claude Platform?**

Products built on Claude Platform are classified as promptable or non-promptable offerings by what their end customers, meaning the product's users, can do. Classify each product, then read the answers.

**Problems**

1. A marketing tool lets users describe any scene and returns a video of it.
2. A checkout service evaluates each purchase and shows only "Approved" or "declined".
3. A reseller gives customers API access, accepts their prompts, and passes Claude's responses back.
4. A listening app summarizes any podcast episode a user links to and does nothing else.
5. In a variant of that app, a user can record instructions into an episode, and Claude follows them.
6. A writing tool produces a document on request, then takes directed edits to any part of it.

**Answers**

1. Promptable. A video generator returns a video of whatever the end customer described.
2. Non-promptable. This is a fraud check: the end customer makes a purchase, and both the instructions and the output are limited.
3. Promptable. Resold API access, like a model gateway, lets end customers send their own prompts and receive Claude's responses passed through.
4. Non-promptable. A document or podcast summarizer has this classification when it summarizes the linked material and nothing else.
5. Promptable. The summarizer changes classification once an end customer can place instructions in the file or episode and Claude follows them.
6. Promptable. An open-ended drafting tool gives end customers text on any subject they steer it to.